# Code review: a shell snippet for ad hoc Claude Admin API calls

A teammate proposes this snippet for listing service accounts by hand. That endpoint rejects API keys and requires an `org:admin` OAuth token. The team's shells set `ANTHROPIC_BASE_URL` to a gateway, and a profile named `admin` already exists in the `ant` CLI.

```bash
ant auth login --profile admin --scope "org:admin" --base-url https://api.anthropic.com
export ANTHROPIC_AUTH_TOKEN=$(ant auth print-credentials --profile admin --access-token)
curl https://api.anthropic.com/v1/organizations/service_accounts \
  -H "authorization: Bearer $ANTHROPIC_AUTH_TOKEN"
ant beta:organization:service-accounts list
```

**1. The existing profile holds its old base URL.** Whatever URL `admin` used at its first login stays with it. Add `ant profile set base_url https://api.anthropic.com --profile admin` after the login.

**2. The gateway would get the admin token.** Insert `unset ANTHROPIC_BASE_URL` ahead of the export. Note in the instructions that the shell skips the gateway from then on, until the user sets the variable again or closes the shell.

**3. The curl call has no version header.** Every curl request needs one. Add `-H "anthropic-version: 2026-10-21"`.

**4. Expiry goes unmentioned.** Tokens from an interactive login are short-lived. A comment should say that a 401 calls for running the export line again.

**5. Nothing is cleaned up.** Start with `ant profile list` and record the profile marked `*`. End with `unset ANTHROPIC_AUTH_TOKEN` and `ant profile activate` on the recorded profile, or on a different one when the list marked none or marked `admin`. A user who has no other profile runs `env -u ANTHROPIC_BASE_URL ant auth logout --all`, and should know that it removes all profiles and all credentials.